**Q: We stream everything. Where do I pick up the list of dropped thinking blocks, and can I just keep the first one I receive?**

When you stream from the beta Messages API with the header `anthropic-beta: thinking-binding-controls-2026-08-01`, the `input_transformations` array (the report of blocks that failed a binding check) arrives in the `message_start` event. Store it, but be ready to overwrite it: a `message_delta` event may send the array again, and in that case you should use the last copy.

This matters after a mid-stream server-side model fallback, where a fallback model ends up producing the response. The last copy then lists the entries for the model that served the response.